# Decision guide: tool, permission callback or transport in the Python Agent SDK

Three extension points of the Python Agent SDK address different needs.

**You want to give Claude a capability written in Python.** Create an SDK MCP tool with the `@tool` decorator. Its definition is an `SdkMcpTool`, a dataclass with a unique `name`, a human-readable `description`, an `input_schema` for validating input (`type[T] | dict[str, Any]`) and a `handler`. The handler is the async function that executes the tool, typed `Callable[[T], Awaitable[dict[str, Any]]]`. If you need to describe the tool further, the optional `annotations` field takes a `ToolAnnotations` value, with examples including `readOnlyHint`, `destructiveHint`, `openWorldHint` and `maxResultSizeChars`. It is `None` by default.

**You want to approve or refuse tool calls with your own logic.** Write a handler for the `can_use_tool` field of `ClaudeAgentOptions`, importing its three types from `claude_agent_sdk.types`:

```python
async def handler(
    tool_name: str, input_data: dict, context: ToolPermissionContext
) -> PermissionResultAllow | PermissionResultDeny: ...
```

Leave the gated tools out of `allowed_tools`, since allow rules approve calls before the handler runs.

**You want to reach the Claude process over a different channel.** Subclass `Transport` (`from claude_agent_sdk import Transport`), for example to use a remote connection rather than a local subprocess. You must write six methods. Four are async: `connect()`, `write(data)` for JSON plus a newline, `close()` and `end_input()`, which closes the input stream. The other two are `read_messages()`, an async iterator of parsed JSON messages, and `is_ready()`, which reports `True` when sending and receiving are possible. This choice carries a maintenance cost, because `Transport` is a low-level internal API that may change between releases, and your subclass has to follow those changes.